Fable 5.2, Sonnet 5.6, and Haiku 5.5 join Claude Opus 5.6 in the current Claude lineup. Each has a 1M context window and 128K max output on the synchronous Messages API.

| Model | Input / output per million tokens | Thinking | Default effort (Claude API) | Knowledge cutoff |
| :---- | :---- | :---- | :---- | :---- |
| Claude Fable 5.2 | $8 / $40 | Adaptive (always on) | `high` | Jun 2026 |
| Claude Sonnet 5.6 | $2 / $10 | Adaptive (always on) | `medium` | Oct 2026 |
| Claude Haiku 5.5 | From $0.10 / $0.50 | Adaptive | `medium` | Jun 2026 |